Crossword constructors use a clue-writing assistant that was built on an older Claude model. Its developer replays saved request bodies on Claude Fable 5.2 to count lost reasoning and gets 400s that say nothing about history edits.

Claude Fable 5.2 rejects certain request shapes before the preserved-thinking check (the match between replayed `thinking` blocks and prior history) ever runs. The developer lists these as things to convert before measuring:

- `thinking.type` set to `enabled` or `disabled`
- a forced `tool_choice` of `any` or `tool`
- an assistant prefill as the last message
- non-default `temperature`, `top_p` or `top_k`

The prefill needs separate attention. The migration's probe script, which replays captured requests, leaves a prefill alone, so the resulting 400 appears in its "not evaluated" line rather than among the measured breaks.